**Rewriting a Desktop task's prompt outside the app**

The prompt of a local scheduled task doesn't have to be changed through a form in Claude Code Desktop, since it is also stored in a file that you can open directly. Whatever you change there applies from the next run onward. The file is the task's `SKILL.md`, in one of two places:

```
Default:                 ~/.claude/scheduled-tasks/<task-name>/SKILL.md
With CLAUDE_CONFIG_DIR:  scheduled-tasks/<task-name>/SKILL.md under that directory
```